`environment_variable` credentials in a Claude Managed Agents vault are substituted at egress, as the request leaves, so code inside the sandbox only ever reads an opaque placeholder from the variable. Clients that need the real value locally break in two known ways. A CLI that validates the key's format, for example by checking that it starts with `sk-`, may fail at startup before making any network call. A client that computes a request signature from the secret, as AWS SigV4 does, signs with the placeholder, and the service rejects the request.